**Product wants a "story so far" panel in our chat UI. We already get a summary from Claude's on-demand compaction, so can we just display that?**

Don't show it to end users. The summary from on-demand compaction (beta, `compact-2026-09-04` header) is readable text, but it can still include confidential values.

On Claude Opus 5.6 and Claude Sonnet 5.6, the default summarization prompt does take precautions. It tells Claude to omit values that your system prompt or system messages say not to reveal, to keep the rule protecting each value, and it permits content that the user shared. That is not a guarantee, so the warning applies on those two models as well.

If you set your own `instructions` in the `compaction` parameter, the default prompt is replaced entirely, so write those same three directions into yours.